**I've contributed to plenty of open source projects by forking and opening a PR. Why can't I do that on the MCP specification repo?**

Opening pull requests on the Model Context Protocol (MCP) specification repository is limited to members of the `modelcontextprotocol` GitHub organization. Members submit their changes by following the repository's `CONTRIBUTING.md`.

Membership is earned by being active on issues or in the project's working groups and interest groups. The Member role on the MCP contributor ladder lists the requirements and says who sponsors a new member.

Until you are a member, you can still open issues and comment on pull requests. You can also push a branch to a fork and ask a member or maintainer to open a pull request that credits you.